The retrieval evaluation in the Retrieval Augmented Generation (RAG) cookbook of Anthropic's claude-cookbooks repository, configured in `promptfooconfig_retrieval.yaml`, does not supply a new prompt each time. It passes the `{{query}}` straight through to each retrieval "provider". In Promptfoo a provider is ordinarily a standard LLM connection, but this evaluation uses custom providers instead, with one written for each retrieval method found in the tutorial notebook `guide.ipynb`.